QA for a parking finder app happens mostly in the iOS Simulator, and since the developer removed the Claude key in favor of Apple's device verification, testers there can't get any answers.

That is expected. App Attest, the mode in which Claude for Foundation Models (beta, Swift, OS 27 betas) authenticates with no shipped key, requires a physical device. Neither the Simulator nor hardware lacking a Secure Enclave can perform it.

On a device, pass the client ID of the app integration created in the Claude Console:

```swift
ClaudeLanguageModel(
  name: .sonnet5,
  auth: .appAttest(clientID: "clid_...")
)
```

While iterating in the Simulator, use a Developer API key scoped to one workspace:

```swift
ClaudeLanguageModel(name: .sonnet5, auth: .apiKey("YOUR_API_KEY"))
```

Keep `.apiKey` out of release builds, since anyone can extract a key from a shipped app.